The newer Claude tokenizer is used by Claude 4.7 and later models and by Claude Mythos Preview. A tokenizer encodes text into tokens, the smallest units a language model processes. Given the same text, this newer tokenizer produces approximately 30 percent more tokens than earlier Claude models do, so counts measured on an earlier model understate counts on these models.